**How should a tool in my MCP App view tell Claude that something went wrong? I've been throwing errors with detailed fix-it instructions.**

Throwing an error or returning `isError: true` is how an app tool, one your view registers for Claude to call, reports a failure. The catch is that the error result Claude receives might not include your message, so your instructions can get lost.

When Claude is able to recover, for instance by changing an input, return a normal result explaining what to change. In TypeScript, an `add_item` handler that gets a bad argument can respond like this:

```ts
return {
  content: [
    { type: "text", text: "Nothing was added. Call add_item with the item's name as a string." }
  ]
};
```